The `unit-economics` skill belongs to the private-equity vertical plugin in Anthropic's GitHub repository anthropics/financial-services. It analyzes unit economics for private equity targets, covering cohorts of annual recurring revenue (ARR), lifetime value against customer acquisition cost (LTV/CAC), net retention, payback periods, revenue quality and the margin waterfall. Its description calls it essential for software/SaaS, recurring revenue and subscription businesses. The skill triggers on "unit economics", "cohort analysis", "ARR analysis", "LTV CAC", "net retention", "revenue quality" or "customer economics".